Priya runs a three-person strategy firm and wants to save Friday afternoons by having AI draft each client deck and sending the result unread. She also hopes it will settle how the story should unfold.

Claude for PowerPoint, the add-in generally available on Pro, Max, Team, and Enterprise plans, suits the drafting: it builds slides from her templates and generates deck structures from a description. Her plan, however, touches uses for which the add-in is not recommended. There are three:

* Final client deliverables that no human has reviewed.
* Presentations holding highly sensitive or regulated data, unless proper controls are in place.
* Standing in for the user's own judgment on design and narrative flow.

Priya should therefore let Claude produce the draft, have someone at the firm read it before a client does, and keep the decisions about look and storyline for herself.